Two days before a client meeting, a vice president on a mergers team has a stack of deal paperwork to read, a table of similar companies to assemble and a presentation to finish. He wonders whether Claude has anything set up for this kind of work.

Anthropic's investment banking plugin for Cowork is aimed at it. Anthropic says the plugin helps bankers with deal workflows and names three: reviewing transaction documents, building comparable company analyses and preparing pitch materials. Those correspond to his paperwork, his table of peers and his deck. It is one of five Anthropic-built finance plugins, each meant to bring the domain expertise, expected output quality and workflow patterns of its function. He can install it directly from Anthropic's public finance plugin repository, or use it as a starting point and customize it for his bank's workflows and terminology.